**Checking that a Research Desk analyst saved what it learned**

Analyst agents in Anthropic's Research Desk workshop (unmaintained sample code in anthropics/cwc-workshops) contribute to a shared memory store that the desk keeps across sessions, and their grading verifies the contribution. Three conditions apply: a note can be found in the desk memory at the location that `memory_note_path` gives, it is about the same SEC filing as the analysis, and it includes the sections of the template. The outcome rubric in `research-desk/prompts/analyze_rubric.md` calls this check "Memory note written".